**Billing and audit-export records in the Claude API compliance activity feed**

The compliance activity feed, `GET /v1/compliance/activities`, lists activities for the caller's tenant: the parent organization, or the organization itself when it has no parent. Four activity types in it cover billing administration and audit log exports.

A `billing_detail_updated` activity appears when one of the organization's billing details changes. Two properties describe the change. The first, `field`, names the detail: `billing_address`, `currency`, `invoice_emails`, `legal_name`, `payment_terms`, `purchase_order`, `tax_ids` or `unspecified`. The second, `action`, says what the member did. A value can be `set` or `removed`, and a change that Anthropic proposed can end in `proposal_accepted` or `proposal_declined`. The fifth possible action is `unspecified`. The value itself is not part of the record, so an activity with `field` equal to `payment_terms` and `action` equal to `proposal_accepted` shows that a member accepted proposed terms without showing the terms.

Updates to the organization's billing email recipients are recorded as `billing_emails_updated`. This activity describes the recipients with two numbers and a boolean: `to_email_count` for the "to" recipients, `cc_email_count` for the "cc" recipients, and `primary_email_set` for whether a primary billing email is configured. All three are optional and can be null.

An audit log export is tracked in two steps. Initiating the export produces `audit_log_export_started`, whose optional `from_date` and `to_date` give the start and end of the export range. Accessing or downloading the export file through its signed URL produces `audit_log_export_accessed`, which carries no date range of its own.